Which scopes make an identity provider issue a token for the right audience? An administrator setting up terminal login on a self-hosted Claude Managed Agents server has to answer that question. The goal is a token whose `aud` claim appears in the `audiences` list of the provider's issuer entry under `auth.issuers` in the settings file. Whatever scopes the provider needs to produce such a token go into that entry's `login_scopes` field, for example `login_scopes: [openid, cma-server.access]`.